**Uploading a directory as a custom skill with the Anthropic Python SDK**

To turn a folder of files into a custom skill for Claude, pass the folder to `files_from_dir` and give the result, along with a human-readable `display_name`, to `client.skills.create`. The Skills API is generally available in SDK 2.x, so `client.skills` needs no beta header. The Claude Cookbook's custom skills tutorial of October 15, 2025 puts that call inside a helper named `create_skill`, then uses the helper for its opening example, a financial ratio calculator called "Financial Ratio Analyzer":

```python
SKILLS_DIR = Path.cwd().parent / "custom_skills"
financial_skill_path = SKILLS_DIR / "analyzing-financial-statements"
result = create_skill(client, str(financial_skill_path), "Financial Ratio Analyzer")
```